**Q: As a controller, I care about reversals and approval limits. I believe the journal-entry skill in Anthropic's finance plugin covers both in its checklist. Does it?**

It does. The review checklist in the journal-entry skill (anthropics/knowledge-work-plugins) has Claude verify before finalizing that the reversal flag is set appropriately, noting that accruals should auto-reverse, and that the entry is within the user's approval authority. The checklist also asks whether the entry is consistent with prior period treatment, whether supporting documentation is referenced or attached, and whether there are any unusual or out-of-pattern amounts that need investigation. The skill separately states that qualified financial professionals should review all entries before posting.